**Worked example: inventorying a service before its `anthropic` Python SDK 1.x upgrade**

A small service calls Claude through Bedrock using the `anthropic` Python SDK 0.x. Before editing, the developer collects these fragments, where `...` stands for omitted arguments:

```python
client = AsyncAnthropicBedrock(
    default_headers={"X-Team": "search", "x-team": b"search"},
)
await client.post(..., body=payload.encode())
await client.completions.create(..., max_tokens_to_sample=256)
await client.messages.parse(..., output_format=Invoice, stream=True)
if isinstance(result, AsyncStream):
    ...
```

The constructor yields two entries. `AsyncAnthropicBedrock`, like its synchronous counterpart `AnthropicBedrock`, may have leaned on the region fallback of 0.x, so it is marked for review. Its header map shows both things to check for: `X-Team` appears in two casings, and one value is `bytes`. The developer repeats that check on `extra_headers` and `ANTHROPIC_CUSTOM_HEADERS`.

The `post` call passes the result of `.encode()` as `body=`. Raw bytes in that argument are affected by the upgrade, whether written as a literal, encoded inline or held in a variable. The same holds for `get`, `put`, `patch` and `delete`.

`completions.create` with `max_tokens_to_sample` is the Text Completions API, which is gone in 1.x. A follow-up search for `HUMAN_PROMPT` and `AI_PROMPT` finds its prompt constants.

The `messages.parse` line needs a split verdict. Passing `stream=` puts it on the checklist. Its `output_format=Invoice` argument hands a model class to the helper, which 1.x leaves unchanged. A raw `output_format={...}` dict would have been listed.

The `isinstance` test counts if it targets a message stream, as a check against `Stream` would. A last search covers `compaction_control`, the marker of client-side compaction in the tool runner, and finds no hits in this service.